**`advisor_tool_result`: where the advice appears**

`advisor_tool_result` is the block in a Claude Messages API response's `content` that carries advice from the advisor tool (beta). The advisor is the stronger model that the executor model consults mid-task. Whether the application can read the advice depends on the advisor. With `claude-opus-5-6`, the advice is encrypted: the executor can read it and the application cannot. With `claude-opus-4-8`, the application can read it. A Python tool entry for readable advice:

```python
{"type": "advisor_20260301", "name": "advisor", "model": "claude-opus-4-8"}
```